A principal investigator would like staff to write some measurements straight onto the study's data forms instead of first noting them in a chart and copying them over. He wants to know whether that is allowed. The NIH/FDA protocol template for Phase 2 and 3 IND/IDE trials, used by the clinical-trial-protocol skill in Anthropic's anthropics/healthcare repository, says it is acceptable to use case report forms (CRFs) as source documents, the original records of trial findings. There is a condition attached. When CRFs serve as source documents, Section 10.1.9.1 of the protocol should state what data will be collected on CRFs and what data will be collected from other sources. The template separately rules out letting the CRF be the only record that a person is taking part in the study.